**Q: Honestly, wouldn't it be simpler to build one general-purpose helper sub-agent that can take on anything the main agent throws at it?**

Anthropic's Agent SDK workshop (anthropics/agent-sdk-workshop) advises against that design. A sub-agent is a specialist that the main agent delegates to, and the workshop's guidance is that these work best with focused, single-responsibility roles. "Researcher" and "fact-checker" are its examples of good ones, since each name describes one job.

An "assistant that does everything" is its example of a bad one, and the reason given is that such a helper is just another main agent. If you have several kinds of work to hand off, define a separate narrow sub-agent for each kind.